Priya, a backend developer, started a database migration task in the cloud an hour ago and now realizes she forgot to mention that the old table must stay readable. She doesn't want to open a browser and hunt for the conversation; she wants to add one instruction from her shell and get her prompt back.

Claude Code handles this with `-p` and `--cloud` together. A cloud session is a Claude Code session that runs on cloud infrastructure, and once it is running, the `claude` CLI can post a follow-up into it:

```bash
claude -p "Keep the old table readable until the migration is verified" --cloud <session-id>
```

The command queues that one message into the session and exits immediately. It does not wait for Claude's reply, so Priya reads the response later by opening the session. She needs to be signed in with `claude auth login`.